Two neighborhood associations merged last year, and some employees still use addresses ending in the old association's name. The Claude admin is preparing invitations for the whole staff and notices that these addresses don't match the domain everyone else uses.

On Claude Team and Enterprise plans, an organization has a list of allowed domains, which are the email domains permitted to join it. Staff whose email address is on another domain need that domain added to the list first. The order matters: the admin opens Organization settings, adds the old association's domain to the allowed domains, and only then brings those colleagues in, for example by email under Organization settings > Members. Each of those invitations takes up a seat as soon as it is sent.